A key without `write:claude_tag` can't be used to change anything through the Claude Tag API, and a key without `read:claude_tag` can't be used for a read. For example, updating a channel's settings is a change and needs the write scope, while listing workspaces needs the read scope. Send the request again with a key that carries the right one. In this beta, which only Claude Enterprise organizations can use, the mismatch is reported as a `403` with the code `api_key_scope_missing`.